**Which environment Claude Code cloud sessions default to**

An organization's default environment for Claude Code cloud sessions is picked with the admin setting "Default environment". The Claude Compliance API reports that choice as an ID in string form when you call `GET /v1/compliance/organizations/{organization_id}/settings`, and a null there tells you that nothing has been configured. The entry, which has `type: "string"`, is named `claude_code_default_worker_environment_id`.